**Decision guide: which authentication path fits a workload on Google Cloud that calls Claude?**

Workload Identity Federation (WIF) exchanges a platform-signed identity token for a short-lived Claude API access token. Three questions settle whether you need it and which issuer signs the token.

**Are you using Claude Models on Google Cloud (Anthropic managed)?** If so, stop here. Google Cloud credentials are how you authenticate, and the Google Cloud WIF setup is unnecessary.

**Does the workload run on Cloud Run, Cloud Functions, App Engine, or Compute Engine?** Each of these has access to the instance metadata server, which hands out a Google-signed identity token for the attached service account. Federate to the Claude API with that token. Its issuer is `https://accounts.google.com`.

**Does it run on Google Kubernetes Engine (GKE)?** Pods have two options.

* *Google-signed tokens.* Turn on GKE Workload Identity for the cluster, then tie the Kubernetes ServiceAccount to a Google service account with the annotation `iam.gke.io/gcp-service-account: inference-worker@my-project.iam.gserviceaccount.com`. The token that results has the same issuer, `email` claim, and fetch URL as on Cloud Run and Compute Engine. Choose this path when you want to configure Anthropic exactly as you would for those environments.
* *Cluster-issued tokens.* Binding to a Google service account is optional. Pods can mount a projected `serviceAccountToken` volume and rely on the cluster's own OpenID Connect (OIDC) issuer, `https://container.googleapis.com/v1/projects/PROJECT/locations/REGION/clusters/CLUSTER`. This issuer is specific to one cluster, replaces `accounts.google.com`, and follows the Kubernetes WIF pattern. Choose it when you prefer not to bind Kubernetes service accounts to Google ones.